**We call Claude through a cloud provider. I assumed the Message Batches API works the same everywhere. Does it?**

It depends on the platform. The Message Batches API, which lets an app send many requests to Claude together in one batch, works on three:

- the Claude API
- Claude Platform on AWS
- Claude Models on Google Cloud (Anthropic managed)

You can't use it on Amazon Bedrock, Microsoft Foundry, or Claude Models on Google Cloud (Google managed). Read the names closely: Claude Platform on AWS supports it while Amazon Bedrock doesn't, and on Google Cloud the answer turns on whether the offering is Anthropic managed or Google managed. Amazon Bedrock and Google Cloud each provide their own way to send requests as a batch.